Once a PDF is on screen in Anthropic's PDF Viewer plugin, the follow-up that Claude is told to suggest varies with what kind of document it is. An academic paper prompts an offer to walk through it and annotate the key findings. A form prompts an offer to help fill in its fillable fields. Contracts and reports prompt an offer to highlight key sections or add review notes. These suggestions are the third step in the instructions of the `/pdf-viewer:open` command, found in anthropics/knowledge-work-plugins on GitHub.